A pattern-matching rule at a real estate listings portal flags stale Claude project files for removal, and in testing it sometimes picks the wrong ones. The developer assumes a mistaken removal can be pulled back from a trash folder within a few days.

No such folder exists for a hard-delete through the Compliance API. Content removed with a `DELETE` endpoint is not retained, the deletion is permanent, and there is no recovery window. The caller of the endpoint controls it, so any safety net has to live in the calling workflow. The same holds for automated enforcement such as data loss prevention rules.

The steps belong in this order:

1. Retrieve the target content through the Compliance API.
2. Write it to the portal's own archive.
3. Issue the `DELETE` call.

A false match can then be recovered from the archived copy.